Claude Fable 5.1 at low effort matched the performance of Fable 5 at high effort on CursorBench 3.2, at a third of the cost, according to Anthropic. Two things made it cheaper: at low effort it did less work per task, and its prompt-cache reads were priced at $0.25 per million tokens versus $1.00 for Fable 5. Even at Fable 5's prices, Fable 5.1 at low effort would have cost about 40% less. Anthropic uses this result to recommend testing stronger models at lower effort, the setting that controls how hard Claude works.